The Instructions field in Claude for Outlook (Claude for M365) is included in every Outlook chat request, along with any text the user wrote or allowed in the Writing style field. A style guide built from sent mail is included only for the user who agreed to build it or to use it. Add-in versions from April 13 to 17, 2026 wrote a short writing-style note into the Instructions field between two marker lines, and chat requests leave that note out.